**Q: I keep looking for something like `client.batches` in the Anthropic Python SDK and coming up empty. Where are message batches, and how do I start one, look it up later and see all of them?**

Message batches are nested under the Messages resource, at `client.messages.batches`. Three methods cover what you describe:

```python
batch = client.messages.batches.create(**params)            # POST /v1/messages/batches
batch = client.messages.batches.retrieve(message_batch_id)  # GET /v1/messages/batches/{message_batch_id}
page = client.messages.batches.list(**params)               # GET /v1/messages/batches
```

Both `create` and `retrieve` return a `MessageBatch`, the object that represents one batch. `retrieve` takes the batch's ID as `message_batch_id`. The `list` method returns `SyncPage[MessageBatch]`, which is a page of batch objects rather than a single one.